**Q: Got an `elst_` ID back from the list call. Next step to get the CSV on disk, in Python?**

Pass the ID to `download` in the Anthropic Python SDK, then write the result to a file. This beta request for the zero data retention (ZDR) eligibility list works only on the Claude API, and the SDK sends the required `platform-efs-attestation-2026-11-05` beta for you.

```python
client = anthropic.Anthropic()

file = client.beta.user_profiles.eligibility_lists.download(
    "elst_011CZkZEw1jJdr7oATSiWoB2"
)

file.write_to_file("eligibility_list.csv")
```

Verify the file before you use it. Its size must match `size_bytes` and its SHA-256 hash must match `sha256`, both from the `file` object in the response that gave you the ID. When either value differs, download the whole file again.